For a ferry-timetable assistant that routes among Claude models, an engineer wants a dashboard separating "we changed models" from "we edited the history", and begins writing a log parser to do it.

The preserved-thinking migration tools for the Claude API already make that split:

- `prefix_diff.py`, which compares pairs of requests, prints `model_switch=A->B` on the pair where the `model` field changed. It never labels that change a MISMATCH.
- The probe prints `model_drops=N` per turn and `model_drop_turns` per conversation. These cover `model_binding_mismatch` entries, where the current model could not read a `thinking` block, and are kept apart from the prefix-break count.

A prefix break means that the harness edited earlier content and needs a fix. The model-drop numbers are reported beside it as reasoning lost by routing, for the product owner to weigh.